**We've connected Claude Tag to several tools besides Slack and GitHub. Under what name do its actions appear in those tools' logs?**

They appear under the service account you created for each connector. That holds for every connected service other than Slack and code, whenever Claude Tag acts as itself. In Slack it posts as the Claude app, and commits and pull requests show the Claude GitHub App.

The service account is the general-purpose audit trail. Because your organization provisioned the credential, the service's own audit log shows Claude's actions under an account your security team already monitors. One exception applies: if a task in a channel uses a member's personal connectors, it runs with that member's permissions and is recorded under that member's name.